A customer account manager has to tell a buyer how many parts might be affected by a defect. The inspector's written notes mention three work orders, but the records tie the material heat to only one of them.

The root-cause-capa skill in Anthropic's Claude for Manufacturing plugin separates these cases on its timeline. A work order counts as a "data join" only when a record ties it to the lot, the part or the event, such as a lot number on its row or a receipt against it. A work order that appears only in the free text of the NCR (the nonconformance write-up) still goes on the timeline, labelled "per NCR text, not a data join", and every conclusion resting on it says so.

Calling all three a clean traceability join would widen the suspect scope on an assertion, and the scope is the number a customer gets told.